**When organization plugins stop reaching Claude Science**

An organization's plugins and the skills from claude.ai no longer arrive in the Claude Science desktop app once plugins and skills have been disabled across a Team or Enterprise organization. An Owner who plans to disable them should count Claude Science users among the members affected, not only those working in claude.ai or Cowork. The setting responsible is the switch for plugins and skills under Policy in Organization settings.